**Opening a directory to Claude in the middle of a response**

Suppose Claude is already responding in Claude Code and you realize it needs files from a folder outside its working directories. You can add the folder right then, and after you confirm, the directory is accessible to the next tool call Claude makes. The command for this is `/add-dir <path>`. The hooks that run following a successful add are your `DirectoryAdded` hooks.